**One async result is enough to rule out an advisor model**

A single running result or late result in a Claude Messages API request brings a compatibility rule into force, and so does merely declaring the wait tool. Breaking the rule gets a 400 error. The rule concerns the model that gives advice: it has to be one that supports async tools. When such a request fails with a 400, the value to inspect is the `model` of the advisor tool.